A facilities manager has an idea for a small tool that shows which office repairs are overdue, using records her team already keeps. She has no developer to ask. In monday, the AI workspace powered by Claude, the feature for this is monday vibe, its app builder. monday vibe turns ideas into live, working apps on the customer's own data, which fits her case because the repair records would be the data underneath the app. monday's Claude Marketplace listing introduces it with the claim "Build any business app in minutes." When she describes the option to her director, she attributes both the breadth and the speed to that listing.